Can the application safely run arbitrary code? Is the smallest possible implementation the goal? Has Anthropic's managed programmatic tool calling on the Claude API turned out not to fit? A developer who answers yes to all three, and who wants Claude to call tools by writing code, has the case for client-side direct execution. Under that approach Claude's code runs locally and unsandboxed, with exposure to code injection through tool calls, so it should be picked only under those circumstances.